A personal copy of your Claude conversations has to be on your device before you move your account into a Team or Enterprise workspace. Requesting the copy isn't enough: the download link goes dead when the personal account closes, so fetch the file ahead of starting the migration. The tool for this is exporting your data, and its output leaves out the originals of files you uploaded.